# Proposal: make Claude Sonnet 5.6 the main model in our support router

**Current setup.** The router starts tickets on Claude Sonnet 5.5 and escalates hard ones to Claude Opus 5.5. When a ticket comes back down, its reasoning is lost, because Claude Sonnet 5.5 can't read thinking blocks (the response blocks that hold a model's reasoning) from Claude Opus 5.5 or Claude Opus 5.

**Gains from the change.** Claude Sonnet 5.6 reads blocks from Claude Opus 5.5, Claude Opus 5 and Claude Sonnet 5.5, so a ticket that arrives from any of the three keeps its reasoning. Tool capacity also grows. One request can hold 256 strict tools (tools held to their schema), up from 20, under Claude Sonnet 5.6's higher schema complexity limits.

**Costs of the change.** Outbound reach shrinks. Claude Sonnet 5.5's blocks carry over to several other models, while Claude Sonnet 5.6's reach only Claude Opus 5.6.

| Move | Reasoning kept? |
|---|---|
| Claude Opus 5.5 to Claude Sonnet 5.6 | Yes |
| Claude Sonnet 5.6 to Claude Opus 5.5 | No, the API drops the blocks from that request |
| Claude Sonnet 5.6 to Claude Opus 5.6 | Yes |
| Claude Opus 5.6 to Claude Sonnet 5.6 | No |

**Required router rules.**

1. Send the full history on every turn, including blocks that the target model can't use. The API does the dropping, and Claude Sonnet 5.6 reads its own blocks again after a switch back.
2. Introduce the larger toolset in new conversations only. When a thinking block is sent back to Claude Sonnet 5.6 after the tools before it have changed, the Messages API returns a 400 error by default.